**Memo to a new teammate: the shape of our Managed Agents turn loop in Java**

Before you edit the code that drives a Claude Managed Agents session, here is why it is laid out as it is. We use the Anthropic Java SDK, where these calls sit under `client.beta()`.

```java
try (var stream = client.beta().sessions().events().streamStreaming(session.id())) {
    client.beta().sessions().events().send(session.id(), EventSendParams.builder()
        .addEvent(BetaManagedAgentsUserMessageEventParams.builder()
            .addTextContent("Review the auth module")
            .build())
        .build());

    for (var event : stream) {
        // message and tool-use branches omitted
        if (event.isSessionStatusIdle()) {
            if (!event.asSessionStatusIdle().stopReason().isRequiresAction()) break;
        } else if (event.isSessionError()) {
            System.out.println("\n[Error]");
        } else if (event.isSessionStatusTerminated()) {
            break;
        }
    }
}
```

Leave the `send` inside the try-with-resources block. The SSE stream carries only what happens after it opens, so moving the user message above `streamStreaming` risks losing the start of the turn.

Keep the SDK at 3.3.0 or later. Looping with `for (var event : stream)` directly over the stream object depends on it.

Please do not add approval code to the idle branch. Some tool calls pause until we allow or deny them, and each of those gets its answer in the branch that handles its own tool-use event. When the session goes idle with the stop reason `requires_action`, the loop has nothing to do there except read on.

Finally, notice that the last two branches differ on purpose. After a session error, work can stay open, so we print a notice and continue. A terminated session is the case where we leave the loop.